# Predict the response: three short drills on plugin scans

Each drill gives an action against the Claude Platform Plugins API. Predict the outcome, then compare.

**Drill 1.** A version's archive could not be processed by the content scan. Two scripts read the version, and only one sends the `ce-plugins-2026-09-01` beta. Do they see the same `reason`?

*Answer:* No. Both see `status` as `errored`, but one gets `scan_invalid_archive` and the script sending the beta gets `scan-invalid-archive`. That beta puts hyphens in place of underscores in the errored `reason` values, so matching code has to fit the beta its requests send.

**Drill 2.** A version reads `errored` with a `null` `reason`, which means that a compliance configuration, such as zero data retention or customer-managed encryption keys, prevented the scan. The configuration is still in place, and you store a new version. What does its scan read?

*Answer:* `content_scan: null`, because the new version is not scanned. No new scan can run under the configuration, and storing a new version is the correct move. A new scan is something to get after the configuration is gone.

**Drill 3.** You are setting up a release pipeline, and the scan of the version you want served is `processing`. May you switch to a different version?

*Answer:* Yes, provided the switch is not an upload of the same files. The version you move to becomes the one you want served, so another stored version or a new upload needs its own scan check. Prefer a stored version with the right content, since an upload can cost members a plugin that is not pinned yet. If a new upload gets the same result and the files have nothing more to change, contact support instead of uploading again.